**Where did the references go?**

A fact-checking extension for journalists started with Claude's web search tool, and its answers came with citations. The developer then added a mode that reads a pasted article link, and answers in that mode carry none.

The two tools on the Claude API have different defaults. Web search always has citations enabled. For the web fetch tool, which retrieves the full content of a specified page or PDF, they are optional and switched off until requested. One field in the tool definition turns them on, shown here with the Python SDK:

```python
client = anthropic.Anthropic()

response = client.messages.create(
    model="claude-opus-5-6",
    max_tokens=4096,
    messages=[
        {
            "role": "user",
            "content": "Please analyze the content at https://example.com/article",
        }
    ],
    tools=[
        {
            "type": "web_fetch_20250910",
            "name": "web_fetch",
            "citations": {"enabled": True},
        }
    ],
)
```

With that setting, Claude is allowed to cite specific passages from the documents it fetched.